The Fitch Solutions plugin for Claude has eight tools whose names begin with `rdr-`. Its Claude marketplace listing gives them as follows:

- `rdr-ask-research`
- `rdr-get-financial`
- `rdr-get-krd`
- `rdr-get-peers`
- `rdr-get-ratings`
- `rdr-get-entities`
- `rdr-get-issues`
- `rdr-get-research-list`

These eight belong to a set of 18 tools, and the remaining ten have names that start with `cs-`.